**`content.id` and the result object (Python SDK)**

`content.id` is the identifier of a `tool_use` block, the block in which Claude requests a tool action. When processing calls to the Claude API text editor tool, the application copies it into `tool_use_id` on the result it returns. The loop visits each item of `response.content`, acts on those whose type is `"tool_use"`, and runs `handle_editor_tool`, a function the developer writes to perform the file operation.

```python
for content in response.content:
    if content.type == "tool_use":
        result = handle_editor_tool(content)
        tool_result = {
            "type": "tool_result",
            "tool_use_id": content.id,
            "content": result,
        }
```